**Q: I'm an Admin on our Team plan and want to migrate the whole company off standalone Claude Design. Why is there no org-wide option?**

Admins can't start that move. On Team and Enterprise plans, only an Owner or the Primary Owner can run "Move everything," and Claude Design and Artifacts both have to be turned on in Organization settings for it to appear.

Owners and the Primary Owner see three choices when moving from the Artifacts page in Claude. "Choose projects" and "Move all your projects" cover only what that person owns. "Move everything" covers the entire organization's projects, templates, and design systems. If a move of everything already ran and left some items behind, that option is labeled "Move what's left" instead.